**Our network team wants exact destinations before they allow egress for a Claude Platform MCP tunnel. What does it connect to, and who runs the other end?**

The destination is the tunnel edge, the set of Cloudflare edge servers that the cloudflared connector in your network dials out to. Give your network team these values:

- IP range `198.41.192.0/19`
- IP range `2606:4700:a0::/44`
- Port 7844, both TCP and UDP

Responsibility for the far end is split. Anthropic provisions and controls the tunnel that runs over those servers, while Cloudflare operates the underlying network. The edge is sometimes called "the Anthropic-operated tunnel edge". These details apply to MCP tunnels on Claude Platform, a research preview feature.